After running a research session on supply chains, a logistics analyst wants to open the raw notes behind the final report and follow the links herself. She used the `/research` slash command from the research-agent demo in Anthropic's claude-agent-sdk-demos GitHub repository, and she needs to know where to look.

The command's Output Requirements step says where findings go and what they contain:

```
- Save findings to files/research_notes/
- Use clear, descriptive filenames
- Include source URLs for citations
```

So the folder she should open is `files/research_notes/`. The command directs that files there carry clear, descriptive names, which helps her pick out the note on a given subtopic, and that they include source URLs, which gives her the addresses to check each citation.